The beta `thinking-display-updates-2026-08-18` belongs on each request that uses progress updates on Claude Platform. Progress updates are brief notes for the user that supported models, including Claude Fable 5.2, write between tool calls, and the Messages API shows them when `thinking.display` is `"updates"`. The feature is in beta. It is also eligible for zero data retention (ZDR), with the exception that restrictions apply to Covered Models.